**Q: Is there an official starter project for Zoom's Video SDK with Vue or Nuxt?**

Yes. The framework-integrations guide for the web Video SDK, part of the Zoom plugin for Claude (`partner-built/zoom-plugin` in the GitHub repository anthropics/knowledge-work-plugins), names `zoom/videosdk-vue-nuxt-quickstart` as the official quickstart repository for Vue 3 and Nuxt 3. It lives at https://github.com/zoom/videosdk-vue-nuxt-quickstart, and the guide lists `main` as its branch. The guide points to this one repository for both Vue and Nuxt. Alongside the link, it gives its own Vue 3 Composition API component and a client-only Nuxt 3 plugin, both of which import the SDK from `@zoom/videosdk`.